An old comment reading "Anthropic, do not touch" sits above a handful of entries starting with `34.162` in the infrastructure repository of a food-truck locator app. Nobody has dared to edit them, and each new environment inherits the block.

They can be deleted. Anthropic has phased out five outbound addresses, meaning addresses it once connected from, and no longer uses them. Remove these from firewall rules and IP allowlists:

```text
34.162.46.92/32
34.162.102.82/32
34.162.136.91/32
34.162.142.92/32
34.162.183.95/32
```

If the app's servers still restrict connections from Anthropic services such as MCP connectors, check during the same change that the current outbound IPv4 ranges, `160.79.104.0/21` and `153.61.208.0/20`, are allowed. Without such a restriction, no replacement entries are needed.